**Giving up on background work without cutting it short**

A loop that waits for a background job after Claude's turn is over needs a point at which it stops. Take an agent whose longest tool needs 5 minutes: the cutoff has to exceed those 5 minutes. Once the cutoff is reached, the loop ends the remaining calls. For async tools on the Claude API, this cutoff is a limit that the application sets itself for the period after `end_turn`.